**Q: We run computer use on the `computer_20251124` tool. I assumed Opus always clicks more accurately than Sonnet. True?**

Not for the 4.6 models. Among models using the beta `computer_20251124` version of Claude's computer use tool, Claude Sonnet 4.6 clicks with more mechanical precision than Claude Opus 4.6. Sonnet 4.6 also holds up better when screenshots must be downscaled heavily.

Claude Opus 4.7 closes much of the distance. Its clicking is roughly as precise as that of Sonnet 4.6, and its larger resolution limit (up to 2,576 pixels on the long edge, versus 1,568 for earlier models) means you shrink screenshots less. All three models need the `computer-use-2025-11-24` beta header for this tool version.